Librarians supervising a cataloguing agent are tired of approving every screenshot. They want a prompt only when Claude is about to use the keyboard.

The computer toolset, in beta in the Claude Python and TypeScript SDKs, lets the `confirm` callable decide by tool name. It is passed to the driver, the class that operates the desktop. Put the keyboard tools in `ASK_FIRST`, approve anything outside that set, and ask a person about the rest through your own `ask_user()` function.

```python
from anthropic.tools.computer import BetaComputerConfirmContext

KEYBOARD = {"type", "key", "hold_key"}
CLICKS = {
    "left_click", "right_click", "middle_click", "double_click",
    "triple_click", "left_click_drag", "left_mouse_down", "left_mouse_up",
}
ASK_FIRST = KEYBOARD

def confirm(context: BetaComputerConfirmContext) -> bool:
    if context.member not in ASK_FIRST:
        return True
    return ask_user(f'Allow the "{context.member}" tool?')
```

If the librarians also want to approve clicks, set `ASK_FIRST` to `KEYBOARD | CLICKS`. The TypeScript equivalent is `new Set([...KEYBOARD, ...CLICKS])`.